On her Ubuntu laptop, Hana told Claude Code's sandbox not to read anything under `~/clients`. She then started a session in `~/clients/shop` and watched a sandboxed command list the project's files without trouble. She suspects a teammate's project settings replaced her rule.

Nothing was replaced. Claude Code merges `sandbox.filesystem.denyRead` entries, the paths that sandboxed commands may not read, from every settings scope the session loads, so her entry and the project's entries both apply.

```json
{
  "sandbox": {
    "filesystem": {
      "denyRead": ["~/clients"]
    }
  }
}
```

The explanation is a platform exception: on Linux and WSL2, the working directory and any path granted write access remain readable when they are at or inside a listed path. One other case is worth ruling out. When `sandbox.filesystem.disabled` is `true`, filesystem isolation is skipped and Claude Code doesn't enforce `denyRead` entries.